**Does the message thread helper in Anthropic's SDKs only send turns? And do we lose anything by choosing Java or Go over Python?**

It does more, and the language doesn't change how it behaves. The helper for message threads (beta, on the Messages API, where the server keeps a conversation briefly so requests stay small) works the same in C#, Go, Java, PHP and Ruby as in Python and TypeScript. Besides sending a turn, it offers streaming a turn, `append`, `update`, `fork`, `params`, a tool runner on the thread, and structured output.

It needs these releases or later: Python 2.2.0, TypeScript 1.2.0, Go v2.2.0, Java 3.2.0, C# 13.2.0, PHP 1.2.0 and Ruby 2.2.0. Rust is the exception, with the `thread` request parameter but no helper.